**Turning on response validation as a setting in the Anthropic Java SDK**

*Our team keeps forgetting to add `validate()` after Claude API calls. Is there a setting that we can switch on instead?*

The setting is `responseValidation(true)`, and you can apply it at two levels. Response validation checks upfront that a response is completely well-typed. For one request, pass `RequestOptions` as the second argument:

```java
import com.anthropic.core.RequestOptions;
import com.anthropic.models.messages.Message;

Message message = client
    .messages()
    .create(params, RequestOptions.builder()
        .responseValidation(true)
        .build());
```

To make it the default for all method calls, set it when you build the client:

```java
import com.anthropic.client.AnthropicClient;
import com.anthropic.client.okhttp.AnthropicOkHttpClient;

AnthropicClient client = AnthropicOkHttpClient.builder()
    .fromEnv()
    .responseValidation(true)
    .build();
```

The client-level option fits your team, since nobody has to remember anything at each call site.